**ZDR and HIPAA status of workload authorization grants**

Zero data retention (ZDR) does not cover workload authorization grants, a beta part of Claude Managed Agents, apart from self-hosted Managed Agents under Legacy ZDR. Sessions are stateful resources, and their transcripts persist until you delete them. The feature is also not eligible for HIPAA, a status shared by all Managed Agents sub-features. The applicable endpoints are `/v1/agents`, `/v1/sessions` and `/v1/environments`.